Session cost in Claude Code can be tied to a user, a session and a model, because the data points that report it carry `user.id`, `session.id` and `model` attributes. The emitting service is identified separately through resource attributes, as in this sample from the Claude Code ROI guide in anthropics/claude-code-monitoring-guide:

```
{ 'service.name': 'claude-code', 'service.version': '1.0.17' }
```

The cost is measured in USD by a COUNTER described as "Cost of the Claude Code session". That telemetry metric is named `claude_code.cost.usage`.